**Where secrets sit inside a code directory**

A Claude Code or Agent SDK agent with nothing more than read access to a mounted project can still come across credentials, so certain files need excluding or sanitizing before the mount. API keys, database passwords, and other secrets are found in `.env` and `.env.local`. Tokens for package registries are kept in `.npmrc` and `.pypirc`. GCP service account keys appear in files matching `*-service-account.json`. Private keys are stored in files matching `*.pem` and `*.key`.